**How the cache read price shapes duration advice across Claude models**

Writing to the Claude prompt cache carries the same multipliers on every current model: 1.25x the input price for the default 5-minute duration and 2x for the 1-hour duration. A miss under either bills the full prefix at the write price rather than the read price. A read never costs more than a tenth of the input price. Together these keep the break-even between the two durations in one range: about 1 paused turn in 30 on Claude Sonnet 5.5 and Claude Opus 5.5, and, judging by prices, similar on other models. The working rule of 1 turn in 20 leaves a margin above that.

Read prices do vary, and they govern a third option, the keep-alive request, which re-sends the last request to refresh a 5-minute entry and costs little more than one read.

| Models | Read price (x input) | When keep-alive beats 1 hour |
| --- | --- | --- |
| Claude Fable 5.1, Claude Fable 5.2 | 0.025x | Pauses run for minutes |
| Claude Opus 5.5, Claude Sonnet 5.5 | 0.05x | Only 1 or 2 gaps in 20 fall between 5 minutes and an hour, none beyond about half an hour |
| Claude Haiku 5.5 | 0.1x | Use the any-model rules instead |

In the middle row's conditions and at default effort, Anthropic measured savings of 8% to 13% on Opus 5.5 and 8% to 16% on Sonnet 5.5. Fable 5.2 saved about 4.5% to 19%; the two Fable models move to 1 hour when pauses approach an hour and few exceed it. A Haiku 5.5 keep-alive costs twice as much, relative to input price, as one on Opus 5.5 or Sonnet 5.5.